# mcpdo daemon directory permissions on Unix

The daemon directory is where `mcpdod`, the connection daemon of the MCP Inspector's mcpdo tool (v2), keeps its socket and lock file. On Unix the directory is created with mode `0700`, or tightened to `0700` if it already exists. It is owned by you and has to be a real directory, not a symlink. The socket and the lock file inside it have mode `0600`. These modes keep other non-root users away from the socket, but they do not stop root or any process running as you.